**Q: I need a `status` field in Claude's JSON that's only ever one of three values. What do people use now that newer models won't let you start the reply for them?**

Use structured outputs on the Messages API, the feature set through `output_config.format`. They make Claude's response follow a schema that you supply, which makes them the replacement for a prefill (a final `assistant` message that you write) whenever the goal is schema-matching JSON. End `messages` with a `user` message, and list your three values in an `enum` in the schema to limit `status` to those options.

One exception applies: on Claude 5.5 and earlier models, the `enum` restriction doesn't extend to capitalization, so account for case when you compare the value on those models.